A desktop support technician at a school district looks after a mix of Office builds. The district runs Claude for M365 on a third-party platform with no Claude accounts, and she wonders how the add-in files chats on machines where Office does not say who is signed in.

Normally the identity is a hash derived from the Microsoft Entra ID sign-in in Office. Builds that lack support for nested app authentication cannot supply that sign-in, and other builds sometimes fail to. When Office fails, the add-in reuses the hash it saved in local storage the last time Office did supply the sign-in. If Office has never supplied it since that local storage was created, the add-in falls back to a per-installation identifier, also held in local storage. This is the same random device identifier carried by model requests, feature-flag requests, and usage events.